A ferry-timetable chatbot needs an SDK class whose exact name its developer has forgotten. She starts a throwaway console project that uses reflection to print every member in the assembly.

A text search of the Claude API C# SDK's DLL is quicker and enough to locate class and property names:

```bash
strings ~/.nuget/packages/anthropic/*/lib/*/Anthropic.dll | grep -i <term>
```

She then writes `Program.cs` with the names that turn up and compiles. A wrong member produces `error CS1061: 'X' does not contain a definition for 'Y'` within a few seconds. The `dotnet run` reflection probe loses by comparison, because its first compile is slow enough to be backgrounded in many environments, which leads to a polling loop.

One limit applies: `strings` does not surface snake_case wire names such as `stop_reason`, whose C# property is the PascalCase `StopReason`.